A comedy writer wants a page of joke artifacts made in the voice of a famous fast-food chain, and his first idea is to take the chain's exact name as his @name on Claude.

Claude profiles, in beta on Ultra plans, have a specific rule for this. A parody or fan profile must say so in both its name and its bio; a disclaimer in only one of them falls short. The username can't be just the name of the person or brand, so his first idea is out.

He should settle this before signing up, because he can't change a username after choosing it. If he can't get a parody username he thinks he should have, he can contact support, which reviews requests without promising any username.